The chat, file, and project endpoints of the Compliance API give compliance reviewers access to claude.ai content. Through them, a reviewer can retrieve and delete chats, file uploads, projects, and project attachments. Only Claude Enterprise organizations can use these endpoints. They support eDiscovery (electronic discovery) exports, data loss prevention (DLP) enforcement, and account-deletion responses. Transcripts of sessions in apps such as Cowork and Claude Code are covered separately, under session transcript retrieval.